A freelance developer has agreed to build a Flutter app in which a yoga teacher runs live video classes. Before writing any screens, she wants to know what has to happen and in what order, from launch to hang-up.

The Zoom plugin, a partner-built Claude plugin in Anthropic's knowledge-work-plugins GitHub repository, recommends a six-step lifecycle for Zoom Video SDK integrations in Flutter:

1. Initialize the SDK with `InitConfig`.
2. Register event listeners and app state handlers.
3. Join the session with a signed token.
4. Start audio, video and share flows through helpers.
5. Handle participant and session events and quality telemetry.
6. Leave the session and run cleanup.

This list gives her an outline for the class screen. Two steps of setup come before the join, media and event handling follow it, and the flow ends with leaving the session and cleaning up.